While reviewing a colleague's handler for mouse calls from the Claude API, Dmitri, a QA lead, finds that it throws an error whenever a single click arrives with no screen position. He asks whether such a call is malformed.

Leaving out the position is allowed. `BetaComputerLeftClickInput` is the input of the `left_click` action in the Claude API beta computer toolset. It clicks the left mouse button at the specified (x, y) pixel coordinate, or at the current cursor position if `coordinate` is omitted.

A missing `coordinate` thus has a defined meaning: the click goes wherever the cursor is at that moment. Dmitri requests a change so that the handler clicks at the pixel position when `coordinate` is given and clicks in place when it is absent. He adds a test for each case, one with a position and one without.